**Designing an escape room from theme to opening night**

An escape room company asks its general-purpose agent, built on `claude-opus-5`, to plan a new room. The drafts read like a hobbyist's ideas: they ignore the company's puzzle-pacing method, its prop budgeting process, and its script format for game hosts.

Agent Skills close that gap. A Skill is a reusable, filesystem-based resource that supplies domain-specific workflows, context, and best practices, which is what turns a general-purpose agent into a specialist. Skills also compose: several can be combined for a complex, multistep task.

The developer creates three custom Skills, one each for puzzle pacing, prop budgeting, and host scripts. With all three available in its environment, `claude-opus-5` uses each automatically when it is relevant. A full room plan can draw on the combination, and each Skill remains a module that was written only once.